The Zoom plugin, a Claude plugin kept at `partner-built/zoom-plugin` in the anthropics/knowledge-work-plugins GitHub repository, includes a tool reference for its bundled Zoom MCP (Model Context Protocol) servers. That reference is based on the documented and observed tool surfaces of two endpoints:

```
https://mcp-us.zoom.us/mcp/zoom/streamable
https://mcp.zoom.us/mcp/docs/streamable
```

It tells readers to treat the raw server tool names as authoritative. Some MCP clients add a namespace in their UI, so a tool may be displayed as `zoom-mcp:recordings_list` or `zoom-docs-mcp:create_file_with_content`.